**`version` path parameter of Delete Skill Version (Claude API)**

`version` is the path parameter that selects which skill version the Claude API's Delete Skill Version endpoint deletes. It is a string, and it identifies the skill version by its version ID.

```
DELETE /v1/skills/{skill_id}/versions/{version}
```

There is one exception. When a request carries the `skills-2025-10-02` beta header, `version` addresses the version by its Unix epoch timestamp instead of its version ID, for example "1759178010641129".